**Seeing what one Claude Agent SDK run cost and consumed**

The cost of a run, its input and output token counts, its cache reads and writes, and its number of turns all arrive with the run itself. The Claude Agent SDK attaches these figures to the event that ends each response stream. In Python that event is the `ResultMessage`, and the attributes to read are `.usage` and `.total_cost_usd`.

```python
# options: ClaudeAgentOptions
async with ClaudeSDKClient(options=options) as client:
    await client.query("Coffee, $6")
    events = [m async for m in client.receive_response()]

usage = events[-1].usage or {}
print(usage.get("input_tokens", 0), events[-1].total_cost_usd)
```